Model, prompt, and tool list stay identical whether an agent's commands execute on Anthropic-managed infrastructure or on your own machines. Claude Managed Agents (beta) achieves this by splitting the configuration in two. What the agent is gets set on the agent itself. Where its tools and code run is decided by a separate object, the environment, which is either a cloud environment operated by Anthropic or a self-hosted sandbox operated by you.